**Claude Desktop 3P, Windows fleet, workspace blocked. Could policy be the cause?**

Yes. Windows security policy can block the workspace in Claude Desktop on third-party (3P), the version of the setup where a managed configuration activates third-party inference mode. This is one of the known installation and setup symptoms, and the troubleshooting guide for it is called "Windows security policy blocks the workspace."

Check that you're looking at the right symptom, because a separate guide covers the case where the workspace or Claude CLI fails to download. If you want your Anthropic representative to look at the failure, open the app on an affected Windows device, select **Help → Troubleshooting → Generate Diagnostic Report**, and click **Export to file** to save the `.zip` report.